A Claude for government user on an organization-created (self-managed) seat tier can be cut off for spending too much over a short window or over a week, depending on which ceiling comes first. Requests stay refused until the ceiling that was hit resets. The two per-user dollar amounts are enforced together, and they are entered on the tier's form as **Five-hour spend limit** for the 5-hour window and **Seven-day spend limit** for the 7-day window.